Long tabletop-RPG sessions make a game-master bot expensive on the Claude API. Its developer plans to delete old turns from the conversation, drop two tool definitions partway through a campaign, and perhaps move to a cheaper model.

Each of those ideas needs one more read first: Anthropic's Preserved thinking page. Any cost change that edits conversation history, `system` or `tools`, or that switches models, calls for fetching that page before the diff is proposed. It lists which Claude models run the preserved thinking check and what happens on each when the check fails, so she looks up both her current model and the candidate replacement.

The page also governs which history edits are valid. The client-side prune recipes in Anthropic's cost guide and cookbook don't account for it, so copying one of them is no substitute for that read.